**Q: Could you give me the rules for streaming plus message threads? I'd like to get timing and retries right before I write the client.**

Two rules cover it on the Messages API (message threads are in beta, header `message-threads-2026-08-12`).

For timing, the response `id` shows up in the `message_start` event, but use it as `previous_message_id` only once `message_stop` has arrived. A continue request (the follow-up that carries just the new messages) sent earlier can return a 404.

For retries, if the stream of a continue request drops before `message_stop`, send that same continue request again. Should the retry fail with `thread_already_continued` or `thread_continue_in_flight`, both 400 errors, replay: send the full conversation from your own copy in a new request with `"thread": {"type": "create"}`.